**Where do big-picture conversations about MCP Apps happen?**

*I don't have a bug. I just have opinions about where MCP Apps should go in the long run and I'd like to hear what others think. I figured everything gets filed as a GitHub issue, so I should open one?*

For that kind of topic, use GitHub Discussions instead: https://github.com/modelcontextprotocol/ext-apps/discussions. Broader discussions about the direction of MCP Apps, the Model Context Protocol extension for building interactive UI applications, take place there.

The issue tracker at https://github.com/modelcontextprotocol/ext-apps/issues has another job. It is where you report a specific problem you encountered or propose an idea for an improvement. Both channels belong to the `modelcontextprotocol/ext-apps` repository, so pick Discussions for your long-run opinions and the tracker for a concrete bug or improvement.